Ten seconds or so of quiet, then a report such as "227 tests passed and 1 failed" naming `test_login`: that is normal when running Anthropic's Python async tool loop tutorial program against the Claude Messages API. The wording varies between runs. Only Claude's `text` blocks make up this output. During the gap, `claude-opus-5-6` has usually requested the background tool and is waiting, by ending its turn or by calling `wait`, sometimes after announcing that the tests are underway. The delay comes from the stand-in tool `run_tests`, whose work is a 10-second sleep.